# How to write the "What to tinker with" section for a workshop agent

When you document an agent with the README template from the anthropics/agent-sdk-workshop repository, "What to tinker with" is where you propose experiments for readers. Fill in its three subsections: "Component selection", "The system prompt" and "Good test prompts".

**Step 1: Propose one addition and one removal.** Under "Component selection", the template offers two experiments. One adds a sub-agent and asks whether it improves a specific thing. The other removes a tool category and asks what breaks. Replace each bracketed placeholder with something from your own agent:

```markdown
- Try adding [sub-agent X] — does it improve [specific thing]?
- Try removing [tool category Y] — what breaks?
```

**Step 2: Name things to tune in the prompt.** "The system prompt" lists particular aspects of the agent's system prompt that a reader can adjust. Every item ends with a question for the reader to investigate:

```markdown
- [Specific thing to tune] — what changes?
- [Another specific thing] — does being explicit help?
```

**Step 3: Write four test prompts.** The last subsection covers four kinds of input, and the template marks them with these stand-ins:

```markdown
- "The default task"
- "A variation that tests a different path"
- "Something that should be easy"
- "Something that should be hard"
```

Swap each stand-in for a real prompt that fits your agent's mock data. A reader who adds a sub-agent or rewrites part of the system prompt can then try the change on the default task, on the alternative path, and on both the easy and the hard request.